**Q: I've never written anything for MCP and I'd like to watch a tiny server work end to end before committing to it. Is there a beginner path, and do I need a compiler setup?**

Anthropic's quickstart "Build your first MCP server for Claude" fits this. An MCP server is a program that gives Claude tools it can call, and the quickstart has you write one in about 50 lines of JavaScript with no build step, so there is nothing to compile.

The server has a single tool, `roll_dice`, and runs on your own machine. You then connect it to Claude Code, Anthropic's command-line coding tool, and watch Claude call the tool. It is meant for developers who haven't built an MCP server before and want to see every piece working before they add authentication, hosting, and real tools.